On one deal, a senior associate owes two deliverables. The partner wants findings written the way the firm always writes them, sorted under the firm's own headings and limited to what crosses its thresholds. The client wants a grid comparing the same data points across every lease.

Two skills in the Corporate Legal plugin for Claude Cowork match these requests. For the partner, she runs /diligence-issue-extraction, which reads the documents in the VDR (the data room), extracts issues according to house categories and materiality thresholds, and produces findings in house memo format. For the client, she runs /tabular-review, which builds a table with one row per document and one column per data point, with every cell cited to its document. Where an admin manages plugins, the plugin may not be available yet.